Half-finished updates are possible when changing several Claude workspace limits in one valid request. Say `requests_per_minute` is written and the next entry, `tokens_per_day`, fails: the call reports an error, but the new request rate stays. Repeating the call is safe, since entries set or clear absolute values. If a colleague edited `requests_per_minute` before the retry, though, the retry overwrites that edit. This is how the Rate Limits API's Set Workspace Rate Limits endpoint behaves, and it isn't available on Claude Platform on AWS.